Mei-Ling prepares a monthly slide for the owners of a furniture retailer. They always ask the same things: which campaigns did best, how Google compares with Bing and Yahoo! JAPAN, and whether results are rising or falling.

The `search-ads-insights` skill in the Windsor.ai for Search Ads plugin for Claude fits this work. Through Windsor.ai it reports, ranks, compares and trends search ads performance in Google Ads, Microsoft Ads (Bing Ads) and Yahoo! JAPAN Ads. The metrics it works with include spend, clicks, impressions, CTR (click-through rate), CPC (cost per click), conversions, CPA (cost per acquisition) and ROAS (return on ad spend). Ranking answers the owners' first question, comparing answers the second, and trending answers the third, so Mei-Ling can cover her slide with this one skill across all three platforms.